**Q: Our campaign just ended and my boss wants a write-up of how it went. Is there something in Claude's Marketing plugin for that, and what would I get back?**

A: Run /performance-report. This command in the Marketing plugin for Claude builds a marketing performance report with four elements: key metrics, trend analysis, wins and misses, and prioritized optimization recommendations. The last element means the suggested improvements come ranked by priority. Wrapping up a campaign, which is your situation, is one of the uses the plugin's listing gives for the command. It is also meant for recurring reports, such as weekly or monthly ones, so you can use it for regular updates as well as for an end-of-campaign review.